Producers at a radio-drama studio share one script-polishing agent, and each fills in a spreadsheet estimating personal usage. The studio routes model calls through its own model gateway and would rather count there.

A self-hosted Claude Managed Agents server can identify a session's creator through two `inference.headers` sources. `creator_subject` is the creator's single sign-on subject, and `creator_issuer` is the `issuer_url` of the creator's identity provider. For the server API key, they read `server` and `cma`.

```yaml
x-creator: { from: creator_subject }
x-creator-issuer: { from: creator_issuer }
```

These values are for metering at your own gateway, so don't use them to grant access. The server omits them from calls to an inference provider's own hostname. Because a subject can be an email address, have the gateway remove both headers before it forwards a call.